**Q: I wrote a Claude Code skill that generates components, and I keep asking Claude to lint them afterward. Can the skill just do that itself?**

Yes. This is an embedded verification loop: the check fires automatically as part of the skill that produces the work, so the workflow runs it without you asking. The simplest version is one line appended to the body of that producing skill's SKILL.md. In her July 22, 2026 article on verification loops in Claude Code, Delba de Oliveira shows a `scaffold-component` skill for new React components that ends this way:

```
After creating the component file, run eslint on it and
address any errors before reporting completion.
```

The line asks Claude both to run the check and to fix what fails before it reports that the work is done.